After setting money aside for a final confirming re-run, the developer of a restaurant-menu translator on the Claude API finds that the remainder covers only part of the planned speed tests. Which tests go first?

A measured latency search (many changes weighed on an eval) spends the remainder in a fixed order and stops where it runs out:

1. Measurements from single requests, logs and counts, with caching first.
2. The quick first pass over model configurations, each a combination of model, effort and thinking.
3. The first full pass over the eval for configurations still in.
4. Their later passes.
5. Changes measured alone on the eval, ordered by expected saving.
6. Combinations, meaning sets of changes switched on together.

If the translator's money ends at step 4, steps 5 and 6 are not run, and the re-run reserve stays intact.